Kwame maintains an agent for a warehouse's operations team. When the server refuses a request to run his bulk inventory reset, his code replies with a homemade error message, because he fears the agent would otherwise wait forever for an answer.

That reply is unnecessary. In Claude Managed Agents (beta, header `managed-agents-2026-04-01`), a custom tool is one the API client runs, and the server's decision on each call appears in `evaluated_permission` on the `agent.custom_tool_use` event. A tool whose `permission_policy` is `{"type": "auto"}` can have calls denied when the server judges them high-risk.

On deny, the client does not run the tool. The server closes the call with an error result itself, any result the client sends for that id has no effect, and the agent continues. Kwame's handler should skip the reset and send no `user.custom_tool_result`, which belongs to calls that were allowed and run.